You set baggage for an end user, but the Claude API spans come back unlabeled. Work through these checks:

- Does your organization have a HIPAA or FERPA data-handling restriction with Anthropic? The API then leaves the attribute unset.
- Is there an email address inside the ID? Replace it with an opaque value.
- In TypeScript, is an OpenTelemetry context manager registered?
- Outside C#, has the W3C baggage propagator been registered with OpenTelemetry?

The attribute in question, sent through the Anthropic SDK as a baggage entry, is `user.id`.